One Claude Console workspace may gain access simply by meeting a set of requirements, while access elsewhere depends on someone assigning the workspace by hand. The difference comes from the type of program involved. Anthropic issues each program to the organization as a whole, and the program then applies at the workspace level. The Cyber Verification Program is an example of the automatic type, covering each workspace that qualifies; other programs need workspaces assigned.